A logistics company runs Claude in a staging organization and a production organization. Each time a new build pipeline needs access without a stored API key, an engineer clicks through the Claude Console twice, and the two setups have started to drift apart.

The Claude Admin API replaces that clicking. It creates and manages Workload Identity Federation (WIF) resources programmatically, and it covers three kinds: service accounts, federation issuers and federation rules. The endpoints sit under the `/v1/organizations` path prefix, the same prefix that the rest of the Admin API uses.

With these endpoints the team can describe its federation setup in infrastructure as code, provision it from CI, and reproduce it in both organizations. One piece remains manual: the `org:admin` federation rule that gives the CI workload its admin access has to be created in the Console, once for each organization.